Helm refuses to proceed for a developer updating a comic-book shop's pull-list agent. He added the version line to the main configuration file and left the smaller ones as they were, thinking that one declaration would cover the deployment.

Self-hosted Claude Managed Agents on Kubernetes takes its configuration from a server values file, `cma-server-values.yaml`, and from sandbox values files such as `cma-values.yaml`. For the upgrade to 0.20.0, all of them are copied into the top directory of the newly extracted archive. Each copy, the sandbox ones included, then gets this line at the top level:

```yaml
release: 0.20.0
```

Without that line, `helm upgrade` fails. He adds it to the remaining copies in the new archive, leaving the old release's files unedited, since they are kept for a rollback.